**Edit written to disk. Exact JSON for telling Claude it succeeded?**

With the text editor tool on the Claude API (`str_replace_based_edit_tool`, type `text_editor_20250728` for Claude 4 and later models), add a `user` message that holds a `tool_result` block:

```json
{
  "role": "user",
  "content": [
    {
      "type": "tool_result",
      "tool_use_id": "toolu_01PqRsTuVwXyZAbCdEfGh",
      "content": "Successfully replaced text at exactly one location."
    }
  ]
}
```

The `tool_use_id` repeats the `id` of the `tool_use` block in which Claude requested the `str_replace` edit, so copy it from the response you received. The `content` string reports the outcome. That wording fits an edit that matched one location; when several locations match or none does, return an error message with `"is_error": true`.